An always-allow Inference hooks server is a push-based alternative to polling the Compliance API. It answers `{"action": "allow"}` to every request and stores what it received. Anthropic initiates the exchange by sending a signed `POST` with the conversation transcript for each governed request, so transcripts reach the server in real time without it having to ask. Inference hooks are restricted to Claude Enterprise organizations.